**Q: I turned on a thinking budget for Claude Haiku 4.5 and assumed it would skip the reasoning step for trivial questions. It doesn't. Is that a bug? And is this kind of thinking billed differently?**

That is expected behavior. With extended thinking on the Claude API (`thinking.type: "enabled"` plus `budget_tokens`), Claude Haiku 4.5 and the other supporting models think at the start of every assistant turn, regardless of how hard the request is. An easy question still gets a thinking phase, though the model can stop well before using the full budget. Billing has no special rules for this mode. Thinking blocks, summaries, signatures and billing all work the same way as they do for thinking in general.